**Q: Example channels and connectors for Claude Tag's "Thread to PR" setup?**

The Claude Tag guide for startups (November 13, 2026) gives an example setup for "Thread to PR", the use case in which Claude, tagged in Slack, turns a discussion thread into a draft pull request.

- **Channels:** #quick-wins, #bug-bash, #product-feedback, #feature-requests, #ux-papercuts, #tech-debt and #design-polish.
- **Connectors:** GitHub, GitLab, Linear, Jira, Confluence, Notion, Figma and Sentry.
- **Threads and routines:** one request per thread, a weekly backlog sweep, a daily PR roundup and a weekly shipped recap.

The backlog sweep and the shipped recap run weekly, while the PR roundup is the daily routine.